"Connected" is what a connector in claude.ai shows when OAuth sign-in to its MCP server has gone through in a Claude Enterprise MCP tunnel setup. Two actions by the person connecting come first: signing in and approving access. Expect this result after either way of pointing Claude at the OAuth endpoints, namely the **Tunnel OAuth configuration** connector setting, which holds the URLs, or split metadata, where both metadata documents are edited to list tunnel hostnames.